The Google consent screen in Claude Models on Google Cloud (Anthropic managed) is a prompt that asks you to allow the Claude Console when you open it. It applies to the Claude Console alone. API and SDK calls made from your own code aren't subject to it. Signing in with Workforce Identity Federation also means you don't get the screen.